Progress on the rebuilt MCP Inspector is measured against seven milestones set at three dates. By the close of Q1, the Web UI and the Inspector Core architecture should be done. By the close of Q2, Core, the CLI and the TUI should be merged to `v2/main`, the old Inspector deprecated, and the new tools generally available. By the close of Q3, Core should run on TypeScript SDK V2, subject to the TypeScript SDK Working Group's timing. These milestones are the Success Criteria in the Model Context Protocol community's Inspector V2 Working Group charter.